**What `docker compose run --rm setup` executes**

Running this command on a Claude Platform MCP tunnel host (research preview, programmatic access) starts a container from `us-docker.pkg.dev/anthropic-public-registry/images/mcp-proxy`:

```bash
docker compose run --rm setup
```

Inside, the entrypoint `/setup` receives `init --api-url=https://api.anthropic.com --output=dir:/data --token-version=1`. It therefore targets `api.anthropic.com` and directs its output to `/data`, which the volume `./data:/data` maps to the host. All of this is declared in the compose file's `setup` service, which sits under `profiles: ["setup"]`.